A designer prepaid for extra Claude usage on her personal Pro plan and now regrets the amount. Her studio may soon bring her account into its organization, and she wonders whether any of the money is recoverable.

She bought usage credits, which fund pay-as-you-go usage on the Pro, Max, and Ultra plans. These purchases are non-refundable, except where local law requires a refund or in cases of fraud, so regret alone doesn't qualify. Her studio's plan may matter, though. Credits bought directly from Anthropic are refunded when a user upgrades to Team in place, moves a personal account to an organization, closes the account with the Start fresh option, or when the account closes at a domain claim deadline. Credits that she has already used are never refunded.